**Checklist: deriving test cases for a Claude support chatbot from its tasks**

Test coverage for a customer support chatbot built with Claude starts before any code exists. One support chat wraps several different tasks together, from answering questions to retrieving information to acting on requests. Breaking the ideal interaction into every task Claude should perform lets you prompt and evaluate Claude on each, and it shows the range of interactions that test cases must account for. Some teams find it helpful to draw an interaction flowchart of the points where a conversation can turn depending on the user's request.

The car insurance example in Anthropic's customer support guide has four task groups, and each suggests checks.

- [ ] **Greeting and general guidance.** Does Claude greet warmly and give general information about the company and the interaction?
- [ ] **Product information.** Does Claude describe electric vehicle coverage, handle questions about unique electric vehicle insurance needs, and answer follow-ups about the quote or insurance details? Are links to sources offered when appropriate?
- [ ] **Context for product answers.** Is the necessary information in Claude's context? Providing coverage details requires it, and a retrieval-augmented generation (RAG) integration might be necessary to supply it.
- [ ] **Conversation management.** When a test customer asks about something unrelated to insurance or cars, does Claude make clear that it does not discuss unrelated topics and then redirect to car insurance?
- [ ] **Quote generation.** Does Claude ask appropriate eligibility questions, adapt them to responses, submit the collected information to the quote generation API, and present the quote?

For a different business, replace these groups with the tasks found in your own ideal interaction.